The test suite of a moving-company quote tool gets its Claude response from a fixture, passes it through two helpers, and finally reads `.text`. Nearby, other tests read `.text` from scraped page elements. The developer upgrading to the `anthropic` Python SDK 1.x needs a rule for which lines to edit.

Origin is the rule. Only a value that demonstrably comes from a `.with_raw_response.` call gets the new handling (`.text()` as a method, plus `await` on `.parse()` and `.text()` for async clients), and the value is followed through variables, return values and fixtures to prove it. Unrelated objects with a `.parse()` or `.text` member are left alone. Imports and annotations that name `anthropic._legacy_response.LegacyAPIResponse` change to `anthropic.APIResponse` for sync clients or `anthropic.AsyncAPIResponse` for async ones:

```python
def body_of(raw: anthropic.APIResponse):
    return raw.text()
```